Porting a Python worker that serves wrapped Model Context Protocol (MCP) tools for Claude Managed Agents (beta) leaves two target SDKs, since `EnvironmentWorker` is otherwise available only in TypeScript and Go. The helper names change as follows.

| Job | TypeScript | Go |
| --- | --- | --- |
| Convert the server's tools | `mcpTools()` | `mcp.NewBetaTools()` |
| Supply the built-in toolset | `betaAgentToolset20260401()` | `agenttoolset.BetaAgentToolset20260401()` |

Register the output of both rows together on the self-hosted worker.